The Apollo plugin installs in Cowork in a single step, through an install link that names the marketplace `apolloio/apollo-mcp-plugin` and the plugin `apollo`:

```
https://claude.ai/desktop/customize/plugins/new?marketplace=apolloio/apollo-mcp-plugin&plugin=apollo
```

After the link has been used, Cowork should be restarted so that the Apollo MCP server, which powers the plugin's Apollo.io skills, starts correctly.